**I want a small Python function that takes one string and hands back its VoyageAI embedding for my Claude RAG pipeline. Do I pass the string straight to the client?**

Wrap it in a list: the text goes to `client.embed` as `[text]`, and you return the first item of `result.embeddings`.

```python
from dotenv import load_dotenv
import voyageai

load_dotenv()
client = voyageai.Client()

def generate_embedding(text, model="voyage-3-large", input_type="query"):
    result = client.embed([text], model=model, input_type=input_type)
    return result.embeddings[0]
```

This helper defaults to the `voyage-3-large` model and an `input_type` of `"query"`. Run it on a text chunk and you get back the embedding, a list of floating-point numbers representing the text's meaning. It needs the `voyageai` library installed and `VOYAGE_API_KEY` set in your `.env` file.